Retrieving a Zoom webinar's absentees and listing its past instances are two read operations with separate OAuth scopes. The Zoom plugin's granular-scopes reference, a file in Anthropic's knowledge-work-plugins repository, lists base, `:admin` and `:master` variants for both endpoints. List past webinar instances is paired with `webinar:read:list_past_instances`. Get webinar absentees has "Get" in its endpoint name, but its scope uses a `list_` resource: `webinar:read:list_absentees`.